**Q: I've always padded my privacy assessments with a dozen or more risks to look thorough. Would the claude-for-legal PIA skill do the same?**

It is told to do the opposite. The pia-generation skill in Anthropic's privacy-legal plugin sets the target this way: "Aim for 2-5 real risks, not 15 padded ones." Its standard is that risks in a Privacy Impact Assessment should be specific and tied to the design of the feature, not generic. The stated reason is that bad risks pad the document and train readers to skim. An entry such as "Data breach" fails that standard, since it applies to everything, while a description of support staff reaching location history through an admin panel that lacks audit logging meets it.